**`web_fetch.max_content_tokens`**

`max_content_tokens` (Number) is an optional attribute of the `web_fetch` entry in `tools.agent_toolset_20260401.configs`, within the Anthropic Terraform provider's `anthropic_beta_agent` resource for Managed Agents. It sets the maximum number of tokens of fetched text content to include in context for each web_fetch call. The limit does not apply to binary content such as PDFs. The number below is only an illustration.

```terraform
tools = [{
  agent_toolset_20260401 = {
    configs = [
      { web_fetch = { max_content_tokens = 10000 } }
    ]
  }
}]
```